**Q: I'm the admin and my Google account can already see everything, so I'll just sign in as myself for the Claude Tag Drive connector. Fine?**

Don't use your own account. A Google connector in Claude Tag is shared, so anyone in a channel where it's on can ask Claude to read whatever the signed-in account can see in Drive, Calendar, and Gmail.

For the Google sign-in route, use a dedicated Google account, for example `claude@yourcompany.example.com`. Such an account begins with no access at all, and it gains only the specific folders and calendars that you share with it. Its activity also appears under a separate identity in Google's audit log instead of under yours.